# Recovering mcpdo connections after the daemon dies

If the mcpdo daemon in MCP Inspector v2 has crashed, your saved secrets and OAuth tokens are intact, but all live connections are gone. Any stdio servers have usually ended as well, having lost their stdin. The leftover files need no manual cleanup: whichever `mcpdo` command runs next spawns a new `mcpdod`, and it removes the stale socket, takes back the lock and publishes a new token. What remains for you is reopening the connections, which is done with `mcpdo connect`.